A grants specialist, Owen, opened the Claude side panel in PowerPoint and clicked to log in. He expected a username and password box inside the panel. What he got was a short code, and no browser window came up.

Sign-in for the Claude for Microsoft 365 add-in in Claude for Government, currently in early access, happens in the user's default web browser, not in the pane. Selecting **Log in** does two things: the pane displays a short code, and the Claude for Government sign-in page opens in the default browser. When the browser fails to open, as it did for Owen, he selects **Continue in browser**, which sits under the code. He'll compare that code with the one on the sign-in page before approving.